**Q: Checking my understanding: when an MCP tool is asked for JSON output, I shouldn't trim fields the way I would for Markdown, correct?**

Correct, according to the Python MCP server guide that ships with the mcp-builder skill in Anthropic's anthropics/skills repository. For JSON, its machine-readable response format, the guide says to include all available fields and metadata. The response should be complete, structured data suitable for programmatic processing, and it should use consistent field names and types. Trimming belongs to the Markdown format, the human-readable option, where the same guide advises omitting verbose metadata, for example showing one profile image URL instead of all sizes.